Replacing the system prompt in a Claude Code or Claude Agent SDK harness with your own text makes you responsible for telling Claude Opus 5 when subagents are warranted. Supplying no system prompt has the same consequence. In either case, add an instruction yourself, for instance one that limits delegation to large, independent, parallelizable tasks and keeps spawn counts low. Claude Code contributes its own delegation instruction on Claude Opus 5 only when the `claude_code` system prompt preset is in use.